`expression` and `timezone` are the two values you define inside the `schedule` of a scheduled deployment, the Claude Managed Agents beta feature that starts agent sessions automatically. The first is a cron expression and the second sets the time zone. C# and Go capitalize them as `Expression` and `Timezone`. Timing can be specified no more finely than to the minute.

```json
{
  "type": "cron",
  "expression": "0 20 * * 5",
  "timezone": "America/New_York"
}
```